**Q: There are a few sites I never want Claude touching in the Claude Desktop browser, even if one of our allow entries happens to match them. Is there a setting that wins over the allow list? And will staff lose access too?**

Use `builtinBrowserBlockedDomains`, a string array in the managed configuration of Claude Desktop on 3P (third-party deployments) since version 2.2553.0. Claude may not open, read, or act on a listed site in the built-in browser, even when an entry in `builtinBrowserAllowedDomains` covers it.

```json
{
  "builtinBrowserBlockedDomains": ["example.com"]
}
```

Staff keep their access, because the list binds only Claude and users can still view those sites. The refusal happens before the site safety check, in which the app checks public addresses against Anthropic's site safety list, so a blocked site's address is never sent to Anthropic.